**Three edits that take a Claude Opus 4.6 computer use agent to Claude Opus 5.6 (Python, Claude API)**

An agent built on the computer use tool needs changes in its request and in its agent loop, the code that executes Claude's actions and returns the results.

**1. Swap the tool declaration.** Older code calls `client.beta.messages.create` with a beta header such as `computer-use-2025-11-24` and a tool like `computer_20251124` that carries `name`, `display_width_px` and `display_height_px`. For Claude Opus 5.6, remove the header and send a bare toolset entry:

```python
client.messages.create(
    model="claude-opus-5-6",
    max_tokens=4096,
    tools=[{"type": "computer_toolset_20260801"}],
    messages=[{"role": "user", "content": "Open the calendar app."}],
)
```

The entry takes neither a name nor a screen size.

**2. Strip the sampling parameters.** If the agent sets `temperature`, `top_p` or `top_k`, delete them, as the request above does. Claude Opus 5.6 can reject them with a 400 error even when the value equals the default. Describe the behavior you want in the prompt. Agents that start from Claude Opus 4.5 or Claude Opus 4.1 need this edit too.

**3. Rework the loop.**

- Iterate over all `tool_use` blocks in the turn. Claude Opus 5.6 can issue several actions together, and a loop that takes only the first block loses the rest.
- Dispatch on the block's `name`. Code that looks in `input.action` is reading the wrong place.
- Copy the block's `toolset_name` onto the result you return for it. Java and PHP spell the field `toolsetName`, and C# and Go spell it `ToolsetName`.

These edits cover the declaration and the core of the loop. The migration from `computer_20251124` has remaining changes beyond them, which should be completed before release.